**Nine tools for SAP Fiori elements work in Claude**

Nine tools come with a Claude marketplace connector whose stated purpose is generating and adapting SAP Fiori elements applications with AI coding assistants. Two have names built on generating a Fiori app: `generate_fiori_app_odata` and `generate_fiori_app_cap`. Three carry the word "functionality": `list_functionality`, `get_functionality_details` and `execute_functionality`. The remaining four are `search_docs`, `list_fiori_apps`, `list_sap_systems` and `download_odata_service_metadata`. The connector that provides this set to Claude is the SAP Fiori MCP Server.